An audiobook store is picking a model to write back-cover blurbs through the Claude API. One candidate was already wired up, so the developer also uses it to score both candidates' blurbs. It rates its own slightly higher, and the decision hangs on that small gap.

The setup invites self-preference. An LLM judge (a model that grades outputs) from the same family as a model under test tends to prefer outputs that resemble its own, so the narrow lead may reflect familiarity instead of better writing.

First, avoid having the exact model under test act as its own judge, and give the grading to another model. Second, because this is a close call, consider a judge from a different model family, or a small jury of several judges, before choosing a winner.